**Checking plugin use across an organization**

An administrator of Claude Code who needs to know whether a plugin is actually in use throughout the organization does not have to ask each person. Counts of plugin installs and of skill activations, spanning all of the organization's machines, are available from two sources: OpenTelemetry events and the Analytics API. Both answer the question at fleet level rather than for one user's machine.